**Where reg-feed-watcher gets its configuration**

The `reg-feed-watcher` skill, part of the regulatory-legal plugin in Anthropic's claude-for-legal repository, checks regulatory feeds and filters new items by materiality. It reads three settings, the watchlist of regulators, the materiality threshold and the feed configuration, from `~/.claude/plugins/config/claude-for-legal/regulatory-legal/CLAUDE.md`. If a required value is empty or still reads `[PLACEHOLDER]`, the skill tells Claude to say so in the output, in specific terms rather than generic ones. When the relevant values are populated, Claude is told to say nothing about config.